**Requirements for `/batch` in Claude Code**

`/batch <instruction>` is the bundled Claude Code skill that splits a large codebase change into independent units and runs a background subagent for each one in an isolated worktree. It requires one of two things: a git repository, or a `WorktreeCreate` hook that creates the worktrees. When used outside a git repository, `/batch` also requires Claude Code v2.1.281 or later.